The creator/live event companion is one of four scenarios that the Zoom Plugin, a partner-built Claude plugin, describes for apps using the Zoom Video SDK with React Native. Its clients, whether on the audience side or the host side, join custom sessions. Features are enabled selectively, and the plugin's reference names four of them: transcription, recording, share and moderation.